**Which Anthropic headers does the Bedrock call for getting a memory accept?**

The Claude API's Retrieve a Memory endpoint on Amazon Bedrock (`GET /anthropic/v1/memory_stores/{memory_store_id}/memories/{memory_id}`) lists two, and both are marked optional. `anthropic-version` is a string, and `anthropic-beta` is an array of `AnthropicBeta` values. The documented curl example includes both of them with these values:

```bash
-H 'anthropic-version: 2026-10-21' \
-H 'anthropic-beta: managed-agents-2026-04-01'
```

Authentication in that example is separate from these two headers. It signs the request with AWS SigV4 credentials and passes the AWS session token in an `x-amz-security-token` header.